**Does API-added text show up in the total?**

Yes. When the Claude API adds text to the results of async tool calls, that text is counted. The wait tool is counted as well, and so is a call that still reaches Claude after a compaction summary. A developer who wants this figure for an async tools request uses token counting, which supports async tools and treats the request by the rules that govern Messages requests.